Delegating, as Anthropic's article "Working with Claude Fable 5 in Claude Cowork" defines it, means handing Claude a decision the user would normally make. The July 16, 2026 article names three ways to do this. A user can delegate the approach, which is how Claude works through the material. A user can delegate the procedure, letting Claude choose among saved team procedures called skills. Or a user can delegate the timing, having Claude set up the schedule for recurring work.